Load timing, persistence through long sessions (called compaction behavior), and authority are the three properties that Anthropic uses to distinguish the ways of giving instructions to Claude Code. Seven methods are compared on those properties: hooks, subagents, skills, rules, CLAUDE.md files, output styles, and system-prompt appends. The comparison appears in an article published June 18, 2026, titled "Steering Claude Code: when to use CLAUDE.md, skills, hooks, and subagents."